**Features limited to the Claude API and Claude Platform on AWS**

A Claude deployment on Microsoft Foundry, Google Cloud Vertex AI or Amazon Bedrock lacks four features that only the first-party Claude API and Claude Platform on AWS offer. Data residency through `inference_geo`, the Message Batches endpoint and the Models API are GA on that pair, while the server-side advisor tool is a beta there. Code that needs one on an unsupported platform should use the first-party Claude API or a different approach.